A boat builder keeps its plugin collection in a 60 MB archive. A plugin of similar size uploaded without trouble last month, but the pre-connection check of the collection is turned away for size.

The Plugins API for Claude Enterprise has two request body limits: 200 MB for an upload and 32 MB for marketplace validation. A larger body returns `413`. Since 60 MB exceeds what `validate_archive` takes, the developer can trim the archive or validate the repository by URL with `validate_repository`.

Later in the same pipeline he meets `409`, which concerns conflicts and not size. It means that a name is taken, that a version's `content_scan` reads `processing`, or that a conflicting upload is in progress. The `error.details.error_code` value narrows it down: `plugin_name_taken` for a marketplace name clash, or `scan_pending`, which he retries once the scan finishes.